**Q: I've been a maintenance planner for years, and the useful stuff is always buried in what the techs type when they close a job. Does the Claude for Manufacturing plugin look at that when a machine fails?**

A: It does. The breakdown-diagnosis skill in the Claude for Manufacturing plugin is used when a machine goes down, and it reads the asset's maintenance history, including the free-text close-out notes that technicians actually wrote. Its inputs also include the sensor window before the failure, meaning the readings that led up to it, and photos of what the technicians can see. The skill therefore draws on sensor data, written history and images.